# Questions About Working With an Existing Federation Issuer on the Claude Platform

The answers below concern a single federation issuer in the Claude platform's beta organization API. In each path, `{federation_issuer_id}` stands for the ID of the issuer concerned.

**Which request retrieves one issuer?**
Get Federation Issuer does, using the GET method:

```
GET /v1/organizations/federation_issuers/{federation_issuer_id}
```

**How is an issuer changed?**
Update Federation Issuer is sent to the very path that Get uses, but its method is POST:

```
POST /v1/organizations/federation_issuers/{federation_issuer_id}
```

**What is the request for archiving?**
Archive Federation Issuer is also a POST. The extra `/archive` segment at the end separates it from an update:

```
POST /v1/organizations/federation_issuers/{federation_issuer_id}/archive
```

**Will an Admin API key work for these calls?**
No. Get, Update and Archive need an OAuth access token that carries the `org:admin` scope, as do the Create and List operations.

**Who fetches the issuer's signing keys?**
Anthropic does, periodically and in the background. This is the automatic JWKS (JSON Web Key Set) polling for a federation issuer.

**How can the health of the JWKS endpoint be monitored?**
The `BetaFederationIssuerPollStatus` object exists for that purpose. It reports the status of automatic JWKS polling for a federation issuer, with fields that summarize Anthropic's most recent fetches of the signing keys.